**Provider switch: three silent effects on existing agents**

Switching the inference provider of a self-hosted Claude Managed Agents server can alter existing agents in three ways, none of which raises an error:

- **Web tools:** `web_search` or `web_fetch` stops being available if the new provider or gateway format doesn't support it, yet the agent's definition continues to list it.
- **Region:** after a move away from `anthropic`, a region pinned with `inference_geo` is still shown but the server ignores it.
- **Speed:** agents with `speed` set to `"fast"` run at standard speed once the server stops accepting fast mode for their model.